A bioinformatics lab is writing a Python agent that calls tools to annotate gene lists for hours. A student finds an older notebook in which the tool runner summarized its own history through `compaction_control`, and tries to reuse it with the current Anthropic Python SDK.

That parameter is gone. It enabled client-side compaction, where the SDK has Claude summarize the conversation and replaces the history with the result. The Python SDK removed it in v1.0, so the tool runner in v1.0 and every later version has no client-side compaction.

The replacement for the lab is server-side compaction at a token threshold, which Anthropic's servers handle. It is compatible with the Python tool runner: delete `compaction_control` and pass the `compact_20260112` edit in the request's `context_management` parameter. Anthropic recommends this approach anyway, citing simpler integration and better token usage calculation than the SDK version offered.